**Questions and Answers on the Zoom Plugin's Web SDK Embedding Guide**

*What is the guide, and which skills does it rely on?*
It is a use-case guide in the Zoom plugin, a partner-built Claude plugin in Anthropic's knowledge-work-plugins GitHub repository. Its subject is embedding the Zoom Meeting SDK or Video SDK in iframes, including iframe setup, CORS headers and cross-origin requirements. The skills it lists as needed are zoom-meeting-sdk (Web) and zoom-video-sdk (Web).

*When are camera and microphone permissions requested?*
The guide requests them before joining the meeting. It awaits `navigator.mediaDevices.getUserMedia({ video: true, audio: true })` in a try/catch, returning true if the call succeeds and false if permission is denied.

*How do the parent page and the iframe exchange information?*
Both use `postMessage`. The parent calls `iframe.contentWindow.postMessage` with an explicit target origin, and its example is a `JOIN_MEETING` message carrying a meeting number and password. The iframe calls `window.parent.postMessage`, and its example is a `MEETING_STATUS` message sent with target origin `'*'`.

*What does a receiver do first?*
It verifies the sender's origin. The `message` listener, in the parent or the iframe, begins with `if (event.origin !== 'https://trusted-domain.com') return;`. Only after that check does it switch on `type`, with cases such as `MEETING_STATUS` and `LEAVE_MEETING`.

*How does a Cloudflare Worker add the cross-origin headers?*
The worker passes each `fetch` event's request to a handler. That handler fetches the original request, copies the response, sets Cross-Origin-Opener-Policy (COOP) and Cross-Origin-Embedder-Policy (COEP) on the copy, and returns it:

```javascript
async function handleRequest(request) {
  const response = await fetch(request);
  const newResponse = new Response(response.body, response);
  newResponse.headers.set('Cross-Origin-Opener-Policy', 'same-origin');
  newResponse.headers.set('Cross-Origin-Embedder-Policy', 'require-corp');
  return newResponse;
}
```